To find out whether your SMTP server accepts mail from a self-hosted Claude Managed Agents server, send a test message to every alert recipient in turn. With three addresses in `mail.recipients`, that means three runs, each with a different `-to` value. The output reports the SMTP server's acceptance or a failure. The command is `check-mail`, run with the `cma-server` binary through `docker compose exec` or `kubectl exec`:

```bash
cma-server check-mail -config /etc/cma-server/config.yaml -to user@example.com
```